Once intake for a demand letter is finished, the litigation-legal plugin in Anthropic's claude-for-legal repository moves on to producing the letter. This second workflow step runs an FRE 408 / privilege / waiver checklist, drafts the letter in `.docx` format and writes the post-send file `checklist.md`. It also offers to create a matter, a portfolio-tracked entry, for the demand. One command performs all of this, given the letter folder's slug:

```
/litigation-legal:demand-draft [slug]
```